When an organization already has an API key and needs to modify it, for example to give it a clearer label or to make it inactive, the Claude API offers a single call for the job. That call is `POST /v1/organizations/api_keys/{api_key_id}`, named Update API Key. It acts on an existing key, picked out by its ID in the URL. It belongs to the beta part of the Claude API reference, filed under organization API keys.